A travel-booking company wants Claude to write itinerary summaries, but its code runs in several places: a main server, some edge functions and a few internal scripts. The lead engineer needs to know whether one library can call the Claude API from all of them.

The Anthropic TypeScript SDK (`@anthropic-ai/sdk`) supports these server and edge runtimes:

- Node.js 20 LTS or later, limited to versions that have not reached end of life (non-EOL)
- Deno v1.28.0 or higher
- Bun 1.0 or later
- Cloudflare Workers
- Vercel Edge Runtime
- Nitro v2.6 or greater

A main server on a non-EOL Node.js release from 20 LTS onward, edge functions on Cloudflare Workers and scripts on Bun 1.0 are therefore all covered by the same package. If the company needs another runtime, it can open or upvote an issue on the SDK's GitHub repository, `anthropics/anthropic-sdk-typescript`.